**WebSearch at the session limit**

Claude Code's WebSearch limit, 200 calls in an interactive terminal session, changes how searches look once it is reached. While the session is at the limit, searches appear in the conversation as calls that did nothing. Claude Code also tells Claude to continue with the information it has already gathered and to say so in its answer.